**Q: We manage a Claude Tag channel with Terraform and want to point the same resource at a different Slack channel. My understanding is that editing the `slack` block forces a replacement instead of an update. Correct?**

Yes. On `anthropic_beta_claude_tag_slack_channel`, a resource of the Anthropic Terraform provider, the `slack` argument holds Slack's identifiers for the channel (`channel_id` and `workspace_id`), and it cannot be updated in place. Changing it replaces the resource: Terraform destroys it and creates it again.

Two conditions matter before you try. The channel that you name has to be in a Slack workspace that your organization owns. Also, `deletion_protection` defaults to `true`, which makes Terraform refuse a replacement, so apply `deletion_protection = false` first, along with `enabled = false` if Claude is on in the channel. The destroy step removes the old channel from Claude Tag with its sessions and memory.